**Keeping an Agent Skill focused on problems that exist**

Authors who start with long instructions can end up covering needs that never arise in practice. To avoid that when building an Agent Skill for Claude (instructions packaged in a `SKILL.md` file), reverse the order: set up the tests, and only afterward write the bulk of the documentation. The content then answers actual failures instead of guesses about future requirements. This practice of building evaluations first is the basis of evaluation-driven development.